**Briefing for a platform administrator: what controls access to Claude in Microsoft Foundry**

Three things determine how an application reaches Claude in Microsoft Foundry: the network, the credential, and the address.

**Network.** The Foundry resource, the object that contains your Claude deployments, can be added to a private network (an Azure Virtual Network). Do this when you want to restrict network access.

**Credential.** Two authentication methods exist, API keys and Microsoft Entra ID tokens. Both work against endpoints of the form `https://{resource}.services.ai.azure.com/anthropic/v1/*`. Applications that call Claude Mythos models should use Entra ID tokens.

An API key is the **Key** value on a deployment's **Details** tab. Over HTTP it travels in the `api-key` header or the `x-api-key` header, and either one is accepted. Whoever holds the key can send requests to Claude through your resource, so it must never be committed to version control or shared publicly.

**Address and key in the Anthropic SDKs.** For API key authentication, the SDK's Foundry client needs the key plus a resource name or a base URL. It picks these values up from environment variables when they are defined:

| Variable | Holds | Example |
| --- | --- | --- |
| `ANTHROPIC_FOUNDRY_API_KEY` | API key | the **Key** value |
| `ANTHROPIC_FOUNDRY_RESOURCE` | Resource name | `example-resource` |
| `ANTHROPIC_FOUNDRY_BASE_URL` | Full base URL | `https://example-resource.services.ai.azure.com/anthropic/` |

The last two are alternatives. The client's `resource` and `base_url` parameters are mutually exclusive, so give each application one of them. From a resource name, the SDK builds `https://{resource}.services.ai.azure.com/anthropic/` itself. C# is the exception in this table: `ANTHROPIC_FOUNDRY_BASE_URL` replaces the resource name in every SDK but that one.